The binder-gauntlet back-tests page from Anthropic warns that its sequence and surface hydrophobicity measures treat alanine differently. The Kyte–Doolittle scale, which underlies GRAVY (mean hydropathy) and the 7-residue hydropathy window, counts alanine as hydrophobic; the page's surface measures do not. Because helical de novo designs are often alanine-rich, one can exceed every reference protein on GRAVY or the window yet sit inside the range on hydrophobic surface. The page advises reporting both, saying which residues drive the sequence number, and letting a solubility assay or a dedicated aggregation predictor settle the question.